**Worked example: seeding a version-controlled plugin list for Slack (Python SDK)**

A team wants its repository to record which plugins Claude loads in Slack. That is one of the main uses of the Claude Tag Bundle plugins endpoints, alongside delivering a plugin to a team from a pipeline and stopping a plugin from loading. The endpoints are part of the beta Claude Tag API for Claude Enterprise organizations, and a Bundle is the object that loads plugins into Claude's Slack sessions.

**Capture the current state.**

```python
import json
import anthropic

client = anthropic.Anthropic()

result = client.beta.organization.claude_tag.bundles.plugins.retrieve(
    "capp_011CZkZjLP1cWxj5EtMmdgbq"
)
with open("bundle_plugins.json", "w") as f:
    json.dump(list(result.plugin_ids), f, indent=2)
```

The read returns a `bundle_plugins` object with `bundle_id` and `plugin_ids`, the same shape that an update returns with the new list. The saved file may include plugins that don't load, such as deleted ones, and a later update is allowed to send those entries back.

**Add an in-house plugin to the file.** The team lists plugins in the Plugins API with the filter `owner_type=organization` and copies the plugin's `id`. The entry is a request and not a guarantee, since the API refuses plugins that don't meet the conditions for adding plugins.

**Add an Anthropic-published plugin.** It won't show up in the Plugins API listing. Because this Bundle should run the plugin, the team reads the Bundle's plugins, adds the plugin in claude.ai, and reads again. The new `plugin_` entry is the ID, and it's valid for the team's other Bundles too.

Each pipeline update should start from a fresh read, because it removes any plugin that the request leaves out.